**`CLAUDE_CODE_DISABLE_BEDROCK_CONTENT_TYPE_DEFAULT`**

`CLAUDE_CODE_DISABLE_BEDROCK_CONTENT_TYPE_DEFAULT=1` makes Claude Code read an Amazon Bedrock streaming body as server-sent events. It is meant for a gateway that both drops the `Content-Type` header and re-emits the stream as server-sent events. Without the variable, Claude Code can't decode such a body and falls back on every turn to a slower non-streaming path, where each response appears only once it is complete.

```bash
export CLAUDE_CODE_DISABLE_BEDROCK_CONTENT_TYPE_DEFAULT=1
```